Claude Code, Anthropic's agentic coding tool, handles "the multi-step engineering work that normally takes a sprint," according to Anthropic. The company names four examples of such work on the page for its webinar "Claude Code for State and Local Governments." Claude Code can read and explain an undocumented system, generate the missing tests, make a targeted change with confidence, or scaffold a new service end-to-end.